View, create, string-replace and error outcomes of text editor code execution each have a separate type in the Claude Messages API. In that order they are `text_editor_code_execution_view_result`, `text_editor_code_execution_create_result`, `text_editor_code_execution_str_replace_result` and `text_editor_code_execution_tool_result_error`. One of the four fills the `content` field of a shared wrapper, which also requires `tool_use_id` and optionally accepts `cache_control`. That wrapper is the `text_editor_code_execution_tool_result` block.

```json
{
  "type": "text_editor_code_execution_tool_result",
  "tool_use_id": "TOOL_USE_ID",
  "content": {
    "type": "text_editor_code_execution_view_result",
    "content": "hello",
    "file_type": "text"
  }
}
```